**Can one Claude Code managed settings file hold different rules for contractors and for staff?**

No. A deployed managed settings file, the administrator's configuration delivered as `managed-settings.json`, through MDM, or through server-managed settings, applies to every machine or account it reaches. To give contractors different values, write a second file or profile and deploy that one to the contractor group, while staff receive the first.

Organizations on an Enterprise plan have another option: they can give a group its own configuration in server-managed settings instead of distributing separate files or profiles. On other plans, a different file or profile per group is the method to use.